Before adopting agents that run in stateful sessions, note two retention facts: session transcripts remain until you delete them, and zero data retention (ZDR) eligibility extends only to self-hosted Managed Agents under Legacy ZDR. Both describe Claude Managed Agents, which is in beta on three platforms: Claude Platform on AWS, Amazon Bedrock and the Claude API. Its beta header is `managed-agents-2026-04-01`.